Some beta structs in the Claude API Go SDK held nothing except a one-value `Type`, and v2 (API version `2026-10-21`) leaves them with nothing for the caller to set. Inside a union, point the field at an empty struct literal:

```go
OfAlwaysAllow: &anthropic.BetaManagedAgentsAlwaysAllowPolicyParam{}
```

Go SDK v2 also provides a constructor for each struct of this kind. For the always-allow policy struct shown here, it is `NewBetaManagedAgentsAlwaysAllowPolicyParam()`.